Tomás, a freelance developer, has a Claude Console account and reads that a Plugin can be updated over HTTP. He plans to try a release script in his own organization before offering it to a client, a publishing house.

His own organization cannot run the test. The Claude Plugins API, including Create Plugin Version (`POST /v1/organizations/plugins/{plugin_id}/versions`, which uploads a new version of an organization-owned Plugin), is available to Claude Enterprise organizations only. Claude Platform organizations, the kind managed in Claude Console, are excluded. Organizations with HIPAA readiness enabled are excluded as well.

Before writing the script, Tomás confirms two things with the client: that it is a Claude Enterprise organization, and that HIPAA readiness is not enabled there. If both hold, the script can run against the client's organization with an Admin API key that has the `write:plugins` scope.